**One tool to keep when trimming the tool set**

Withdrawing tools partway through a conversation is possible with mid-conversation tool changes (beta) on the Claude Messages API, but one tool needs care. Any request that contains a running result (an async call still in progress) or a late result (a result delivered afterward) fails with a 400 error unless that tool is available once the last message has been taken into account. The tool in question is the wait tool used with async tools.